**Glossary: vocabulary for two-model designs on the Claude API**

**Effort.** A Claude setting with levels such as `low`, `medium` and `high` that trades cost for intelligence. An *effort curve* plots eval score against cost per task as the level changes.

**Executor.** The cheaper model in an advisor design. It runs the agent loop and does most of the work.

**Advisor.** The frontier Claude model that the executor consults on hard decisions. The pairing earns its price under two conditions: the capability gap between the models is wide, and consultations really happen. On Anthropic's coding benchmark the flagship pairing fell about on the executor's own effort curve, meaning the advisor bought roughly what more effort bought. An effort sweep and a price for the stronger model alone therefore come before adoption.

**Consult rate.** How often the executor asks its advisor for help. It is the fragile variable of the design. A reduction in effort can move a pairing from consulting on most tasks to almost none, after which it scores below the executor alone.

**Orchestrator.** A frontier Claude model that plans a job and delegates bulk work to cheaper *workers*. It needs many independent pieces to hand off, ideally too many for one context window. A single dependent chain, or a job that fits in one context, still pays for a plan, a handoff and a merge. Wherever Anthropic measured such work, the coordinator's model alone at lower effort came out ahead.

**Model-switch costs.** The penalty for moving one conversation between models: a cold prompt cache and, where the new model cannot read the old one's thinking blocks, lost reasoning. Any design that routes a single conversation between models inherits them.

Advisor and orchestrator are the only two measured shapes in which two models beat one. Each is an architecture change and is validated as one.